# Design note: how the delivery channel affects gateway keys in Claude Desktop on 3P

A gateway deployment of Claude Desktop on third-party (3P) starts with `inferenceProvider` set to `gateway`, plus a base URL and credentials. Whether two of those keys take effect depends on how their values reach the device.

## The keys involved

- `inferenceGatewayBaseUrl` (string, since 1.2581.0) is the full URL of the inference gateway endpoint.
- `inferenceGatewayOidc` (object, since 1.6889.0, now deprecated but still working) names an external identity provider for gateway sign-in. It pairs with `inferenceCredentialKind` set to `interactive`, and the user's token from that provider goes to the gateway as the Bearer credential.

## Rule 1: consent

Both keys are consent-required. When a bootstrap server delivers either value, it applies only after the user approves it. The approval is skipped if machine-scoped device management set the bootstrap server's address, and the `trustBootstrapDelivery` key overrides that default behavior.

## Rule 2: origin pinning

The base URL carries a second restriction. A bootstrap-delivered URL has to share the origin of `bootstrapUrl`; a URL on any other origin is dropped by Claude Desktop. The restriction ends when `bootstrapOidc` is set.

## Comparison

| Where the value is set | User approval | Origin pin on the base URL |
|---|---|---|
| Bootstrap server | Required by default | Applies unless `bootstrapOidc` is set |
| MDM profile | None | None |
| Local configuration file | None | None |
| Enterprise Admin Console | None | None |

## What the gateway still has to do

No delivery channel replaces token validation. A gateway that receives tokens through `inferenceGatewayOidc` must check the audience claim (`aud`), because without that check it accepts any token from your tenant.